**Q: After the session-report analyzer runs, which parts of its output is Claude supposed to look at?**

The session-report skill, one of Anthropic's Claude Code plugins in `anthropics/claude-plugins-official`, sends the output of its bundled analyzer, `analyze-sessions.mjs`, to `/tmp/session-report.json`. Its second step tells Claude to read that file and skim six sections of it:

- `overall`
- `by_project`
- `by_subagent_type`
- `by_skill`
- `cache_breaks`
- `top_prompts`

This reading comes before Claude copies the HTML template and writes the report's findings and suggestions, which the skill asks to be tied to actual project names, numbers and timestamps from the JSON.